The growth lead at a recipe-costing startup would like Claude to bring up her company's tool when a chef is working out what a menu costs. Her developer has been hunting for a setting that switches this on.

The feature is Suggested Connectors, which lets Claude recommend a connector in-chat when it is relevant to the user's task. No switch exists for it: every entry in Anthropic's directory is automatically eligible, with no separate opt-in.

The obstacle is how the startup distributes its MCP server. Customers currently add it to Claude by entering its URL, which makes it a custom connector, and custom connectors are never suggested. The developer's next step is to submit the server for Anthropic's review so that it becomes a directory connector. Once listed, it is eligible, and Claude can recommend it when it is relevant to what a user is doing.